**Getting a file ID for a PDF in Python**

To obtain a reusable ID for a handbook PDF, open the file in binary mode, pass its name, the file object and its format (`"application/pdf"`) together as one tuple, and read `id` from what comes back. In the Anthropic Python SDK, the method that does this is `client.files.upload()`, which stores the file in the Claude API's Files API.

```python
import anthropic

client = anthropic.Anthropic()

with open("handbook.pdf", "rb") as f:
    uploaded = client.files.upload(file=("handbook.pdf", f, "application/pdf"))

file_id = uploaded.id
print(file_id)  # file_011CNha8iCJcU1wXNR6q4V8w
```